**Q: I'm new to Zoom's Video SDK on Windows and writing C++. How do I get the main SDK object in the first place, and how do I get rid of it when I'm done?**

You use a pair of factory functions. According to the Windows API reference in the Zoom plugin (a partner-built Claude plugin in the anthropics/knowledge-work-plugins repository), `CreateZoomVideoSDKObj()` creates the object and returns a pointer to `IZoomVideoSDK`, the SDK's main interface and singleton entry point. `DestroyZoomVideoSDKObj()` destroys it. Neither function takes arguments, so you do not pass the pointer back when destroying the object.

```cpp
// Create SDK object
IZoomVideoSDK* CreateZoomVideoSDKObj();

// Destroy SDK object
void DestroyZoomVideoSDKObj();
```

From the returned `IZoomVideoSDK*` you reach initialization, session management and the feature helpers for audio, video, chat and sharing.